`NumberSchema` defines a numeric field in a Model Context Protocol (MCP) elicitation form, the form a server requests with `elicitation/create` to gather non-sensitive information from the user via the client. In the 2026-07-28 specification, its required `type` is either `"number"` or `"integer"`. It can also carry `title`, `description`, `minimum`, `maximum` and `default`, all optional.

```json
{
  "type": "number",
  "title": "Display Name",
  "description": "Description text",
  "minimum": 0,
  "maximum": 100,
  "default": 50
}
```